An event planner needs availability from a dozen venue websites. Each site makes him pick a date, move through a few screens and submit a request before it shows anything. Reading the page text is not enough, and he does not write code.

For work like this, the TinyFish plugin for Claude includes `tinyfish-automation`, its default component for browser automation and web automation. It is a goal-driven agent that acts on websites in a live cloud browser, so the starting point is the outcome he wants, such as finding open dates at a venue. The TinyFish listing says to use it when a task needs a real browser to act on a site, for example to navigate websites. The planner's job meets that condition, because the information appears only after actions are taken on the page.